The close-out script at a ticketing platform always writes a number back after an outage. For engineers who never had a personal Claude Enterprise ceiling, that leaves them pinned to a fixed value of their own, when before the outage they simply followed their team's default.

Rolling back a temporary raise in the Spend Limits API (Claude Enterprise organizations only) has two branches. A per-user override is a cap set on one member. If the member had one before the incident, restore the amount recorded before the raise with `POST /v1/organizations/spend_limits`. If they had none, remove the temporary override:

```
DELETE /v1/organizations/spend_limits/{spend_limit_id}
```

The ID is the `id` returned when the override was written. After deletion the member inherits their group, seat-tier or organization default again, and is unlimited if no level has one. Trigger the rollback when the incident system marks the incident closed, using an Enterprise Admin API key with `write:spend_limits`.